Hugo maintains an MCP server, a server that gives Claude tools, shipped in a Claude Code plugin. The server is set to load its tools up front, but one rarely used export tool doesn't need that. He was considering moving it to a second server just to keep it out of the initial set.

A per-tool setting avoids the split. Claude Code 2.1.285 (September 29, 2026) changed MCP tools so that a tool setting its own `_meta['anthropic/alwaysLoad']` to false stays deferred, meaning not loaded up front, even when its server is set to `alwaysLoad`. This holds for `--mcp-config`, Agent SDK and plugin servers. The tool's metadata looks like this:

```json
{ "_meta": { "anthropic/alwaysLoad": false } }
```

Hugo leaves the server on `alwaysLoad` and adds that value to the export tool alone.